`inferenceModels[].prefer1m` and `modelPrefer1mContext` express a preference for the 1M context window in third-party deployments of Claude Desktop, and v2.31226.0 (2026-10-08) changed their effect. Each model that offered 1M and had the preference showed as one model picker entry, with no standard entry beside it. New sessions on that model used the 1M context window, including for people who had picked the standard entry, while sessions already started kept theirs. Before this release, the preference only moved the starting selection, and only for the first model.